# Troubleshooting: an agent's progress updates vanish on Claude Sonnet 5.6

**Symptom.** After a switch to Claude Sonnet 5.6 on the Messages API, the interface shows few or none of the progress updates that the model writes between tool calls.

**Cause.** By default, Sonnet 5.6 returns `thinking` blocks with a signature but no text. The reasoning is hidden, and so is any progress update placed in such a block. How this appears depends on the previous model:

- Claude Sonnet 5, Sonnet 4.6, Sonnet 4.5, Sonnet 4, Haiku 5.5 and Haiku 4.5 put updates in `text` blocks. Sonnet 5.6 delivers an update longer than a sentence or two in a `thinking` block, so it drops out of view.
- An interface that displayed updates on Claude Sonnet 5.5 through the `between_tools` thinking type also stops showing them.

**Fix.** Add `display` to the thinking configuration. The field is `display_` in the Ruby SDK and `Display` in the C# and Go SDKs.

| Value | What comes back | Note |
| --- | --- | --- |
| `"updates"` | Only a summary of each progress update | Needs the `thinking-display-updates-2026-08-18` beta header |
| `"summarized"` | Reasoning summaries plus progress updates | Default on Sonnet 4.6, Sonnet 4.5, Sonnet 4 and Haiku 4.5 |

For the second value, the thinking object is:

```json
{ "type": "adaptive", "display": "summarized" }
```

The renderer needs a matching change: show `text` blocks and non-empty `thinking` blocks, keeping their arrival order. Asking for progress updates in the prompt is a further option.